How long do you have to retrieve an agent's files on a Docker Compose deployment of self-hosted Claude Managed Agents? Archiving a session removes them within about 1 hour, and deleting it within about 2 hours. A failed session, archived or not, holds them until 7 days after its last turn, as does an idle session with no pending tool call. A session awaiting a tool call answer from your client or a worker holds them throughout the wait. These times govern when the stack removes the session's `/workspace` volume with all its contents.